Lena is writing a small helper so that her insurance company's scripts stop repeating the same URL and headers whenever they configure Claude in Slack. She needs to know which parts stay constant.

In the Claude Tag API (beta, Claude Enterprise plans), every path starts with `https://api.anthropic.com/v1/organizations/claude_tag`. Requests send `x-api-key`, `anthropic-version: 2026-10-21` and `anthropic-beta: experimental-claude-tag-2026-10-21`, and those with a body add `content-type: application/json`. This request lists bundles, the packages of access attached to channels:

```bash
curl \
  "https://api.anthropic.com/v1/organizations/claude_tag/bundles" \
  -H "x-api-key: $ANTHROPIC_API_KEY" \
  -H "anthropic-version: 2026-10-21" \
  -H "anthropic-beta: experimental-claude-tag-2026-10-21"
```

Without the `anthropic-beta` header, every endpoint returns `404`. Only the organization's primary owner can create the key, in **Organization settings > API**. It needs `read:claude_tag` for `GET` and `write:claude_tag` for `POST` and `DELETE`.